**Proxy settings: one hour open, idle timeout well above 15 seconds**

Up to an hour of open connection, no buffering, and an idle timeout comfortably longer than 15 seconds are what a proxy must allow for Claude Code self-hosted runners, the processes that run cloud sessions in your network (public beta, Team and Enterprise plans). The 15-second figure comes from Anthropic's keep-alive, which by default arrives at that interval or more often. These settings apply to the `text/event-stream` response that delivers a session's messages, returned by this request:

```text
GET https://api.anthropic.com/v1/code/sessions/<session-id>/worker/events/stream
```